Before giving Claude control of a desktop, ask whether the task ever goes outside a browser. If every step consists of opening pages, reading their content, and interacting with them, the computer use tool is not the nearest match. Claude Platform has a separate tool for that case, which operates on webpages in the developer's own browser environment. It is called the browser use tool.